**Claude for M365 stops sending traces and logs but metrics continue**

Traces and logs from the Claude for M365 add-in can stop entirely, reaching neither the organization's collector nor Anthropic, while metrics carry on as before. An administrator who sees nothing arriving at a custom OpenTelemetry collector can check for this state. It begins once the add-in has loaded a collector address that it refuses.